**Questions about what can keep a Claude Code mod's hook from taking effect**

*Can another mod hide an event from mine?*
Only a mod that comes earlier can. In Claude Code, the hooks that mods register for one event are linked into a middleware chain: each hook's `next` function invokes the hook of the following mod, and the last `next` reaches Claude Code's own behavior. The outermost mod, which is the first, chooses whether the rest run. A mod positioned after yours can't prevent yours from seeing the event.

*Which mod sees the result last?*
The first one does. It receives the event ahead of the others and gets the result after them. This JavaScript hook acts on both sides of `next`:

```javascript
on('tool.call', async ($, e, next) => {
  $.ui.log('Claude is about to use ' + e.tool)
  const result = await next(e)
  $.ui.log(e.tool + ' finished')
  return result
})
```

*Does the first mod see every tool call?*
No. `PreToolUse` hooks configured in managed settings run ahead of the first mod's `tool.call` hook. A call that a managed hook blocks never reaches the `tool.call` hook of any mod, so the code above logs nothing for it.

*My `ui.render` hook returned without throwing. Why was it treated as failed?*
Throwing is only one way to fail, alongside timing out and returning a result of the wrong shape. Claude Code counts a `ui.render` hook whose tree doesn't validate as having returned the wrong shape. The session continues. If the hook has no `.catch` error handler and hadn't called `next`, it's skipped and the next handler takes its place.